Going back to an earlier version is easier when it is clear who made which edit. Anthropic's changelog describes a feature that shows who edited what for this purpose, so that users can return to a previous version. The feature is called tracked changes, and it came with the general availability release of Claude Data, formerly Claude Dashboards.